**Path policy options on `AgentToolContext`**

`AgentToolContext`, the execution context for tool calls on self-hosted Claude Managed Agents workers (beta), offers two path settings.

| Python | TypeScript | Go | Effect |
| --- | --- | --- | --- |
| `allowed_roots` | `allowedRoots` | `AllowedRoots` | Extra directories, beyond the working directory, that the file tools can reach |
| `read_only_roots` | `readOnlyRoots` | `ReadOnlyRoots` | Directories under which `write` and `edit` refuse paths |

The file tools are `read`, `write`, `edit`, `glob` and `grep`. Commands run through `bash` are bound by neither setting.